An IT technician looks after a mix of laptops, some still on old Claude Code builds. On the old ones, installing a newly published plugin sometimes fails as not found even though the user typed the catalog's name, as in this command:

```text
/plugin install <name>@<marketplace>
```

The version can explain it. Before v2.1.232, Claude Code refreshed the marketplace (the plugin catalog) named in an install only after the plugin lookup missed, and only when auto-update was on for that marketplace. On such a version, a marketplace with auto-update off was not refreshed by the install, so a stale catalog stayed stale.

The technician can refresh it by hand in a session and then retry the install:

```text
/plugin marketplace update <marketplace>
```